A successful sample lookup of an organization invite in the Claude API reference comes back with status 200 and a JSON body of ten fields. Three hold timestamps (`invited_at`, `expires_at`, `accepted_at`), one is a nested object (`created_by`), one is an array (`rbac_group_ids`), and the others are `id`, `type`, `email`, `role` and `status`. This body is the example response of the beta Get Invite endpoint.